A weather bot running on Claude Sonnet 5.6 sends this `tool_choice` to the Claude API so that one specific tool must be called:

```json
{"type": "tool", "name": "get_weather"}
```

Claude Sonnet 5.6 rejects forced tool use, so the request fails with a 400 whose message is `tool_choice: type "tool" and "any" are not supported for this model.` The bot recovers by sending `{"type": "auto"}`, naming `get_weather` in the prompt, and retrying whenever no call comes back. Had the forced call existed only to pull out JSON, structured outputs (`output_config.format`) would be the fix.